# Decision Guide: Search or Ask During Plugin Customization

When Claude uses the cowork-plugin-customizer skill from Anthropic's knowledge-work-plugins repository, it needs context about the organization it is customizing a plugin for. The skill's reference file `search-strategies.md` describes two routes to that context. The choice turns on whether any knowledge MCPs, the MCP connections Claude can search for organizational information, are configured.

**If knowledge MCPs are configured, use the suggested searches.** The reference supplies a pattern for each category. Two examples show the range:

- To identify the CRM, search "Salesforce" OR "HubSpot". Deal mentions and customer record links are the signs to look for.
- To find workspace or project IDs, search for existing integrations or bookmarked links, and look for admin or setup documentation.

**If no knowledge MCPs are configured, ask the user.** The reference tells Claude to skip automatic discovery and go straight to AskUserQuestion, which presents the user with questions and options. This applies to all categories, so the CRM and the workspace or project IDs become questions along with everything else.

**When writing the options, leave out `None` and `Other`.** The reference states that AskUserQuestion always includes a Skip button and a free-text input box for custom answers, and it gives this as the reason not to list those two options. A question about the CRM might therefore offer Salesforce and HubSpot. A user with a different CRM can type its name into the free-text box, and a user with no answer can press Skip.